"If I let an assistant see my account, can it spend my money?" asks Amara, a freelance illustrator who wants to repay a friend for a train fare.

With the Versine plugin, Claude is able to look up her balance and her recent activity, locate the friend among her contacts, and prepare a draft of a payment or a request. A draft is where Claude's part ends. Versine's listing on the Claude marketplace states: "Nothing leaves your account until you review it and approve it with your passkey in the Versine app." So Amara can ask Claude whether she has enough to cover the fare and have it draft the payment. By the listing's account, the money moves only after she opens the Versine app, reviews the draft and approves it with her passkey.